**Replacing a weekly copy-and-paste job**

An IT operations lead at a consulting firm spends Fridays typing engagement codes into Claude projects and downloading spend files for the billing system. She wants her own scripts to do both.

Claude Enterprise offers two APIs for this. The Admin API sets project tags, the labels such as `cost_code` that tie a project to a code. The Analytics API's usage and cost reports return spend grouped by those tags. Both APIs are in beta, so paths and names may change, and her scripts may need updates.

She can't create the keys herself unless she is the Primary Owner, who makes them in Organization settings > Organization > API. Setting tags needs the `read:project_tags` and `write:project_tags` scopes. Pulling spend needs the Analytics API turned on and the `read:analytics` scope.